Halfway through tuning a Claude-powered code-review bot, a developer sees the eval score jump after a tiny prompt edit. It later turns out that a teammate upgraded a dependency and disabled a tool that same morning, so nobody can say what caused the jump.

Eval hill-climbing on a Claude app guards against this with an environment fingerprint, recorded together with the baseline (the run of the unmodified app). The fingerprint covers the repo commit, the lockfile hash, local patches or stubs, disabled tools and the model id. It is re-verified before each round's run. If it has changed, the developer re-baselines, because the comparison with the old number is broken whichever way the score moved. For the code-review bot, the new lockfile hash and the disabled tool would each have shown up in that check before the run started.